An observation about a client relationship that can't be traced to anything is left out of the advisor's prep document. The ones that stay each show where they came from: a field name such as "per CRM notes field" for CRM material, or a date, plus a meeting ID when returned, for material from a meeting-intelligence tool like Zocks. Claude receives this citation requirement for relationship signals from `/pre-meeting`, one of the skills in Anthropic's Claude for Financial Advisors plugin.